When a Claude Agent SDK project is scaffolded, the choice of package manager is meant to follow the user's preference: pip or poetry on the Python side, and npm, yarn or pnpm on the TypeScript side. Claude is also expected to look for existing directories and files before it creates any. Both directions appear in the `/new-sdk-app` command, which belongs to the Agent SDK Development Plugin (`agent-sdk-dev`) in the anthropics/claude-plugins-official GitHub repository.